A single response from the Claude Enterprise Compliance API's remote session list holds 100 sessions at most unless the caller raises `limit`, which goes no higher than 500. Walking a longer list means repeating the call to `GET /v1/compliance/apps/sessions/remote`, copying each returned `next_page` token into `page`, and stopping once `next_page` comes back `null`. With no ordering specified, the most recently created sessions arrive first, which is the behavior of the default `order_by=created_at`.